`network_mode: "service:mcp-proxy"` is set on the `cloudflared` service in the Compose file of the MCP tunnels quickstart, part of a Claude Platform research preview for connecting Claude to private MCP servers. It refers to `mcp-proxy`, the service that runs the proxy, and accompanies a command aimed at localhost:

```yaml
command: tunnel --no-autoupdate run --url http://localhost:8080
network_mode: "service:mcp-proxy"
```

The 8080 in that URL is the same port as in the proxy's `listen_addr: ":8080"`.